A Rust MCP (Model Context Protocol) server that talks over standard input and output needs the SDK's server implementation, its procedural macros and its stdio transport. The MCP weather tutorial gets these with a single dependency line that lists the features `server`, `macros` and `transport-io` on the `rmcp` crate at version `3.4`. The line goes under `[dependencies]` in `Cargo.toml`:

```toml
rmcp = { version = "3.4", features = ["server", "macros", "transport-io"] }
```